**Why "default" shows up as Manual**

A teammate's onboarding note told Hana to start Claude Code with its approval behavior set to `default`. She opens her JetBrains IDE, finds an option called Manual and nothing named default, and wonders whether the note is out of date.

The note and the interface agree. A permission mode is the baseline approval behavior for a Claude Code session, and the mode whose value is `default` carries the label Manual in the CLI, in the VS Code and JetBrains extensions, and in the desktop app. The Manual option in front of Hana is the `default` mode her teammate meant.

The name also works in the other direction. Claude Code accepts `manual` as an alias for the value, so writing `manual` where the mode's value is expected means the same as writing `default`.